Monday mornings at a chain of fitness studios start with a manager clicking a button that launches an agent to compile last week's attendance. When the manager is away, no report appears. The developer has also been sketching code to start a fresh container for every studio's run.

Two AWS services that work with Claude Managed Agents on Amazon Bedrock (beta) cover these chores. Amazon Bedrock AgentCore Runtime executes the agent's built-in tools inside the developer's AWS account and provides a separate container for each session, so one session per studio means one container per studio. Amazon EventBridge Scheduler can start sessions on a schedule, which replaces the Monday button.

To use the runtime, the developer sets a session's `environment_id` to the ARN of the AgentCore Runtime or of one of its endpoints.